**Taking a payment in the middle of a tool call**

Aisha builds an MCP server for booking train tickets. At the final step the traveler has to pay, and her first draft asks for the card number in a form shown by the chat application.

The Model Context Protocol (specification 2026-07-28) rules that out: servers must not use form mode elicitation, where data is collected through and exposed to the client, for payment credentials. URL mode elicitation is the right tool. It lets a server direct the user to an external URL for an out-of-band interaction, meaning one that must not pass through the MCP client. It is essential for auth flows, payment processing, and other sensitive or secure operations.

Aisha's server sends an `elicitation/create` request with `mode: "url"`, a `message`, and the payment page's `url`. URL mode arrived in the `2025-11-25` specification version and may change in future revisions.